The US Data Zone Standard deployment type keeps Claude's inference within the United States on Claude in Microsoft Foundry. It is an option for deployments hosted on Azure. It matters because `inference_geo`, the parameter that selects an inference location per request on the first-party Claude API, is not applicable on Microsoft Foundry, so the choice is made at deployment level instead.